The log-triage bot at a game studio appears to do nothing. Its developer creates a session in Claude Managed Agents (beta), gets a successful response, and waits for work that never begins.

A session, which is an agent instance running within an environment, has a two-step lifecycle. Creating the session is step one, and sending a user event is step two, the one that starts work. His code stops after the first step.

He can send a user event afterward, or collapse both steps into one call by supplying events at creation. The field is `initial_events`, spelled `initialEvents` in Java and PHP and `InitialEvents` in C# and Go. In Python:

```python
session = client.beta.sessions.create(
    agent=agent.id,
    environment_id=environment.id,
    initial_events=[
        {
            "type": "user.message",
            "content": [{"type": "text", "text": "Summarize the crash logs."}],
        },
    ],
)
```